**The `opusplan` alias in Claude Code**

`opusplan` is a Claude Code model alias that works as a special mode involving two models. While the session is in plan mode, it uses the `opus` alias. For execution, it switches to the `sonnet` alias. Select it like any other alias:

```text
/model opusplan
```

On the Anthropic API, `opus` gives Opus 5.6 and `sonnet` gives Sonnet 5.6.